A market-analysis startup needs a research agent, and its developer suspects the job is common enough that a starting design already exists. She would like to begin from that design instead of a blank description.

Claude Managed Agents, the hosted service where Anthropic runs the agent loop and sandbox, has quickstart templates, and the onboarding command accepts a template's name after the subcommand:

```
/claude-api managed-agents-onboard deep-researcher
```

Here `deep-researcher` is the quickstart name, and onboarding proceeds from that template. Had she run `/claude-api managed-agents-onboard` with nothing after it, she would get the standard interview, which opens by asking her to describe the agent. That route can also lead to a template: once the job has been described, the interview offers a fitting quickstart template one time before going on.